`aws-external-anthropic.amazonaws.com` is the AWS service principal that receives access to your KMS key when you set up customer-managed encryption keys (CMEK) on Claude Platform on AWS. The key policy names it like this:

```json
"Principal": {
  "Service": "aws-external-anthropic.amazonaws.com"
}
```

Take this name only from Anthropic's published documentation. A principal name that arrives by email or chat should never go into the policy.